Continuous modernization analysis is a feature of the AWS Transform plugin in the Claude plugin marketplace. It scans a user's repositories for three kinds of finding: tech debt, security vulnerabilities, and upgrade opportunities. The feature goes beyond reporting, because the plugin then remediates what the scan found directly.